An inventory team runs a protected MCP server over HTTP. Marco, who maintains it, notices that connecting apps ask for far more permission than a simple file read needs, because his rejection of unauthenticated requests says nothing about what is required.

MCP authorization (specification version 2026-07-28) gives him a place to state it. An MCP server SHOULD put a `scope` parameter in its `WWW-Authenticate` header, as defined in RFC 6750 Section 3, naming the scopes (the permissions) needed to access the resource:

```http
HTTP/1.1 401 Unauthorized
WWW-Authenticate: Bearer resource_metadata="https://mcp.example.com/.well-known/oauth-protected-resource",
                         scope="files:read"
```

A client that reads this header knows at once which scopes to ask for during authorization. The practice follows the principle of least privilege and keeps clients from requesting excessive permissions.